**Q: We're comparing Claude plans. Which ones let us get the same skill to several people without everyone uploading it separately?**

Team and Enterprise plans do, in three ways. Organization owners can provision skills for all users through organization settings. Individuals can share skills with colleagues, if an owner has enabled sharing. Individuals can also publish skills to the organization, if an owner has turned on publishing.

On all other plans (Free, Pro, Max, and Ultra), each person uploads skills to their own account, which is done in Customize > Skills. For five colleagues on Pro plans, that means five separate uploads.